`roles/claude.user` (display name Claude User) is a predefined IAM role in Claude Models on Google Cloud (Anthropic managed). It allows everything the read-only `roles/claude.viewer` role allows and adds the ability to create and change workspace resources. That covers sending messages and counting tokens. It also covers managing batches, files, skills, and Claude Managed Agents resources.